An error or an unexpected status at the end of linking a cloud account calls for the Linked cloud accounts troubleshooting guide, which matches what you see in Anthropic's Verification Portal to its fix. To tell whether you need it, click **Done** in the linking flow and read the account's page that opens. The guide is for every outcome other than the expected one, which is the status **Linked**.